**We're moving our Anthropic Terraform provider setup off one engineer's machine. Where should the state live, and what should we require of that storage?**

Put the state in a remote backend, meaning shared storage that Terraform uses for its state. For the Anthropic Terraform provider, the backend should be encrypted, versioned, access-logged and access-controlled, and it should support locking. Limit read access to the pipeline that applies the configuration.

These setups are examples:

- S3 with a KMS key and least-privilege IAM
- GCS with a customer-managed key
- HCP Terraform

HashiCorp's "Manage sensitive data" guide covers the remaining practices for protecting Terraform state.